`session.user.id` identifies the person behind a transcript returned by the Claude Compliance API local session messages endpoint, which serves Claude Enterprise organizations and covers sessions that ran on users' machines. Match that ID against the local session list endpoint or `GET /v1/compliance/apps/sessions/local/{session_id}` to get an email address. The neighboring field, `session.user.email_address`, is of no use for this: the messages endpoint never resolves email addresses and always returns `null` there, whether or not the account still exists.